During code review at an online auction house, a senior engineer opens the handler that fires whenever a seller submits a listing. Inside it, the code builds the assistant's configuration and then starts the conversation. The nightly scheduled job for unsold lots does the same thing.

Both are mistakes in Claude Managed Agents code. An agent, the stored configuration of model, system prompt and tools, is a persistent resource. An `agents.create()` call inside a function that runs per request or per cron tick leaves orphaned agents, adds create latency each time and defeats versioning. The call belongs in one-time setup, with the resulting ID persisted. The Python handler then only starts a session, which is one stateful interaction with the agent:

```python
def on_listing_submitted():
    return client.beta.sessions.create(
        agent=AGENT_ID,  # persisted during one-time setup
        environment_id=ENVIRONMENT_ID,
    )
```

The nightly job reads its stored ID the same way.